**An escape-room host that must always do something**

An escape-room venue runs a game-master assistant that must act on every turn: give a hint, change the lights or reset a slow mechanical puzzle. New controls unlock as players enter each room.

On the Claude Messages API, the slow reset suits async tools, whose results can arrive later. Requiring an action is forced tool use. It is supported with async tools only where the model and the thinking setting allow forced tool use. A forced choice can also pick the wait tool, which Claude calls to wait for a running call, so the app's code has to handle a wait as well as a hint.

Unlocking controls room by room is a mid-conversation tool change. Adding or withdrawing a tool is supported with async tools. Inference hooks, which the developer also considered, are available only to Claude Enterprise organizations.